**Catching API exceptions and raising `ToolError`**

`ToolError` should also replace the exceptions that an API library raises, in version 2 of the MCP (Model Context Protocol) Python SDK. An `if` statement can't detect an API that never responds, since there is no response to check. The library raises its own exception instead, and because that exception isn't a `ToolError`, Claude sees only `Error executing tool find_available_rooms`. Below, `api` is the tool's connection to the booking API, and `httpx2` is the library providing it.

```python
# Inside find_available_rooms:
try:
    rooms = await api.get("/rooms")  # call the booking API
except httpx2.RequestError:  # no response arrived
    raise ToolError(
        "The booking API isn't responding. "
        "Tell the staff member to try again later."
    )
```